**I heard ZDR covers interleaved thinking on every Claude model, no strings attached. Accurate?**

Only partly. Interleaved thinking, the reasoning that Claude does between tool calls after a result comes back, is eligible for zero data retention (ZDR). The "no strings" part is wrong, because restrictions apply to Covered Models. Eligibility of the feature doesn't lift those restrictions, so check whether the model you plan to use is a Covered Model before you assume that ZDR applies without conditions.

The point reaches many tool-using agents on Claude Platform. Interleaved thinking is on by default on the Messages API as part of adaptive thinking, and it is always on in Managed Agents.